To ask Claude for a full volunteer program infrastructure, a user can state who the organization is and what is broken, then list each deliverable. A tutoring nonprofit, for instance, explains that it has 45 volunteers, that its role descriptions are out of date, that onboarding varies and that records sit in scattered spreadsheets. It goes on to request role descriptions, an onboarding system, communication templates and a tracking system. Claude Academy's volunteer management use case builds its sample prompt this way.